**Q: How do I push an event into a Managed Agents session? I tried `events.create` in the TypeScript SDK and it doesn't exist.**

The method is called `send`. In the Anthropic TypeScript SDK, you post events to a beta Managed Agents session with `client.beta.sessions.events.send`, passing the session ID first and the request parameters second:

```ts
client.beta.sessions.events.send(sessionID, { ...params })
```

This call makes a POST request to `/v1/sessions/{session_id}/events`, and its return type is `BetaManagedAgentsSendSessionEvents`. The session events namespace has no `create` method. Its three methods are `list`, `send` and `stream`, and `send` is the only one that issues a POST. The other two read events with GET requests.